Keeping secrets out of client code is the aim of one best practice for apps built on Zoom's Meeting SDK or Video SDK. Such apps authenticate with an SDK JWT signature, and the advice is to create that signature on the server so that no secret is exposed in the client. The guidance appears in the authentication reference of the partner-built Zoom plugin for Claude, which Anthropic's knowledge-work-plugins repository hosts under `partner-built/zoom-plugin`.